A code-migration assistant asks Claude to rewrite entire source files. Short files come back fine, but on an office network the biggest jobs sometimes hang and then fail with no reply. The developer uses the Anthropic TypeScript SDK with a large `max_tokens` value and waits for one complete, non-streaming response.

That combination should be avoided. For a non-streaming request, the Claude API sends the response headers only when the response is complete. Some networks might drop idle connections after a period of time, and the request can then fail or time out without receiving a response from Anthropic.

The streaming Messages API is the better fit for longer-running requests. In the TypeScript SDK, the developer calls `client.messages.stream()` and then `finalMessage()` to collect the complete rewritten file. Passing `stream: true` is the alternative when the assistant needs to read the events itself.